Fable and Mythos models both work with async tools on the Claude Messages API. With that feature, an application replies to a slow custom tool call immediately using a `tool_result` whose `status` is `"running"`, and Claude carries on until the final result is sent. The supported Fable IDs are `claude-fable-5`, `claude-fable-5-1` and `claude-fable-5-2`. The supported Mythos IDs are `claude-mythos-5`, `claude-mythos-5-1` and `claude-mythos-5-2`. A request that contains a running result must also declare the wait tool in `tools`.